A warehouse inventory bot makes one Claude API request per question and shows whatever comes back. When a picker asks how many pallets remain, the response holds a request to check stock but no number, and the screen stays unhelpful.

The stock check is a client-executed tool, meaning it runs in the developer's application. That category covers user-defined tools like this one and Anthropic-schema tools such as `bash` and `text_editor`. The model can't run the application's code, so the application has to drive an agentic loop, a cycle of repeated requests.

Each tool call is a round trip: the model asks, the application executes, the application reports back, and the model continues. The developer adds code that runs the check when a `tool_use` block appears, returns the count in a `tool_result` block, and repeats while `stop_reason` is `"tool_use"`.